**Our cron job re-downloads the whole MCP Registry on every run. I'd like to make it incremental. At what point should I move my checkpoint forward?**

Move it only at the end of a successful run. A service that mirrors the MCP Registry (an aggregator) does the full paginated download once. Later syncs call `GET /v0.1/servers` with the `updated_since` query parameter instead of downloading the entire registry again.

Within one sync, keep the same `updated_since` timestamp on every request while you follow each `nextCursor`:

```bash
curl "https://registry.modelcontextprotocol.io/v0.1/servers?updated_since=2025-10-23T00:00:00.000Z&cursor=com.example/my-server:1.0.0"
```

Save the new checkpoint, the timestamp your next sync starts from, only after all pages have been applied successfully. If a page fails midway, the old checkpoint stays in place. The registry is in preview, so data resets may occur before general availability.